Two sisters run a ceramics shop on Etsy and disagree about what to change next quarter. Lena thinks the product descriptions are the weak point, while Maya suspects the way mugs are boxed. Neither has read all the customer feedback closely.

The review-patterns skill in the Review Replies for Etsy plugin, a Claude marketplace listing, summarizes Etsy reviews along three lines: what buyers praise, what they complain about, and what to fix in the listing or packing. Since it covers both listing and packing, it speaks to each sister's guess. The skill is meant for when a seller asks what customers say, or wants review insights or common complaints. With the plugin added to Claude, Lena and Maya can ask what their customers complain about most and use the review-patterns summary in their planning.